Applying the setup again with the same values is the repair for changed grants or settings on a Cloud Storage bucket used for Enterprise Frontier Safeguards (EFS, beta) customer-owned storage. Check that the plan destroys nothing. An apply doesn't restore a deleted custom role, which needs this command within 7 days:

```bash
gcloud iam roles undelete
```

A disabled key version needs the command below, preceded by `restore` when the version is scheduled for destruction:

```bash
gcloud kms keys versions enable
```

Other causes go to your Anthropic account team.